**Q: We want a fresh token for our MCP tunnel, which we installed with Helm and Workload Identity Federation. Do I have to uninstall and start over?**

A values change and an upgrade will do it. With programmatic access, the Anthropic Helm chart for MCP tunnels (research preview on Claude Platform) has a `tunnel.tokenVersion` key in `values.yaml`. Incrementing it rotates the tunnel token on the next upgrade of the release. If it currently reads `"1"`, change it to:

```yaml
tunnel:
  tokenVersion: "2"
```

Editing the file alone changes nothing until you upgrade. When the setup component runs again for the rotation, it reuses the stored tunnel ID and does not create a second tunnel.